An in-house litigator with a portfolio of matters needs one frame for triaging them and one record to report from. Anthropic's anthropics/claude-for-legal repository addresses this with a plugin in which an initial cold-start records risk calibration, the dispute landscape and house style. New matters pass through a uniform intake that produces structured log entries and history files for each matter, and the log feeds both status rollups and deep-dive briefings. That plugin is the Litigation Counsel Plugin, `litigation-legal`.